**Getting a message from one Claude Code session to another**

A person working in two Claude Code sessions may want something from the first to reach the second. Claude can carry that message across, and the feature that allows it is cross-session messaging. The sender and the recipient are both your own sessions. This is a different job from the one subagents do: a subagent is spawned on demand for a task, works in isolated context and returns a summary, while cross-session messaging has Claude send word between sessions of yours.